The commerce-prompt-caching skill, from the commerce-builder plugin in anthropics/commerce-agents, defines the cacheable prefix of a request by its order: `tools` comes first, `system` follows, and the messages come last. Within that prefix, a cache breakpoint is a mark that ends a span, and the next call reads that span back from cache. The reference shopping and merchant agents use this ordering to decide where their breakpoints go, with one in each of the three parts.